Deciding whether to restate tool changes after a summary comes down to inspecting one field. If the block has it, restate nothing about tools; if it does not, re-declare every change that should still apply. The field is `tool_changes`, found on the `compaction` block from Claude API on-demand compaction (beta `compact-2026-09-04`) when the compaction request also carried the `inline-tools-2026-09-15` header. It holds the net tool changes of the summarized messages, and works provided the block is returned unmodified and that header accompanies it each time.

```python
# Python: block is the compaction block as a dict
redeclare_tools = "tool_changes" not in block
```